**Another duplicate button**

An engineering manager at an online retailer notices a pattern in pull requests. Whenever an AI agent turns a design into code, it writes a fresh button or card, although the team already has those components. Nadia wants the agent to know what exists and to reuse it.

The Figma MCP server, the Figma connector in the Claude marketplace, handles this through Code Connect. The server informs AI agents about existing components, and it derives that knowledge from Code Connect information. The connector's listing names the feature "Code smarter with Code Connect" and says that reusing a team's actual components boosts output quality.

Because the component knowledge comes from Code Connect information, that information is what Nadia's team relies on when it adds the connector to Claude. Among the connector's tools is one named `get_code_connect_map`.